**Q: I'm new to this. I want Claude Code on Amazon Bedrock to run my login script when AWS credentials expire, but the script asks me to type a code into the terminal. Will that work?**

Not as written. The setting for this job is `awsAuthRefresh`, which is meant for a command that modifies your `.aws` directory, such as a browser-based SSO sign-in. In an interactive Claude Code session you can see what the command prints, so a URL or a code shown on screen is visible to you. The limit is that you can't type input to the command, so your script's prompt can't be answered. A browser-based sign-in such as `aws sso login --profile myprofile` suits the setting.